**Q: Agent layer separate from the cloud layer: does Quantium see anyone actually treating it that way?**

Yes. Justin Spratt of Quantium, an AI and data analytics company headquartered in Australia, told Anthropic in a Claude Enterprise customer Q&A that the more sophisticated digital-native customers Quantium works with treat the agent layer as a separable choice. He granted one constraint, which is that an enterprise's data has to reach a model before it produces value. Even so, he said "interoperability between the hyperscalers is real," meaning the large cloud providers whose platforms, such as Amazon Bedrock and Google Agent Platform, Quantium builds agents on. In his account, most enterprises have not yet realized this and still make the agent and infrastructure choice as one decision.